A chemistry tutor's Claude account was terminated, and he is sure it was an error. He has been searching for a way to contest the decision from a browser where he is signed out, and he can't get to any form.

What he needs is Anthropic's appeal form, which exists for people who feel their Claude account was wrongly suspended or terminated. The steps are short:

1. Go to claude.ai.
2. Log in with the banned account itself.
3. Fill out the appeal form.

His trouble comes from being signed out. The appeal form can be accessed only by a user who is logged in, so the tutor has to sign in with the credentials of the terminated account first. After he submits it, Anthropic's Safeguards team can investigate further why the account was disabled.